A theater box-office chatbot built on Claude is measured by how many turns a ticket purchase takes. Its test table hides that figure, shows zeros for web searches, and can't price the model being tried.

Both problems are handled in `.claude/hillclimb/<flow>/_state.json`, the file that also declares `metrics` for evals in the `/claude-api build-eval` layout.

A `perf_fields` list declares the per-case performance fields that the runner actually measured. It suits flows that didn't track some default columns (`latency_s`, `tool_calls`, `web_searches`, `usage`) or that have different meaningful fields, and it makes the table show real measurements instead of zeros.

A `prices` map covers models absent from the full viewer's built-in price table, in this shape:

```
prices: {model_id: {in, out}}
```

The viewer needs those rates because it derives `cost_usd` from each row's `model` and `usage`.